A nightly sync job at a university's IT department has fetched details of the same MCP server for weeks. One morning it logs a `404` for that ID, although nobody changed the code, the key or the headers, and lookups of other IDs still succeed.

The job uses the Get Connector endpoint of the Claude API, `GET /v1/organizations/connectors/{connector_id}`, and this endpoint returns `404` for a connector that the organization has removed. The maintainer asks the administrators, learns that the server was removed the day before, and drops the stored ID.

A `404` alone does not prove removal, because a request missing the header `anthropic-beta: ce-connectors-2026-09-16` returns the same status. The job should rule that out first. The Connectors API is in beta and available to Claude Enterprise organizations only, not to Claude Platform (Claude Console) organizations or those with HIPAA readiness enabled.